`list_cost.amount`, in the `usage` of a Claude Managed Agents (beta) session, expresses cost as a whole number of cents written as a string. It is not a dollar figure. A currency code accompanies it.

```json
{
  "list_cost": {
    "amount": "187",
    "currency": "USD"
  }
}
```

This object means $1.87. The number is the session's cumulative consumption priced at public list rates.